**Briefing: how the review-reputation example report handles its sources**

This briefing concerns `reference/examples/example-report.md`, a file of the review-reputation skill in the small-business plugin of Anthropic's knowledge-work-plugins GitHub repository. The file is a worked report for the sample business Okonkwo Mechanical, and it answers an owner who wants to know what people are saying and why his Google rating fell.

**What was available.** HubSpot, PayPal and Gmail were connected, and Shopify was not. The Google reviews came from an export the owner, Ray Okonkwo, downloaded, while Yelp was read from the web.

**What was pulled.** Public reviews are only part of the evidence. The report also draws on payment disputes, support tickets and email, and it prints a count for each source:

```
Google reviews (export)      14 in window
Yelp (web, partial)           6   — page shows most recent only
PayPal disputes               2
HubSpot tickets               9
Gmail threads                11
Shopify orders                —   not connected
```

Shopify keeps its row even though it supplied nothing, and it is labeled "not connected."

**How complete each review source is.** Yelp's public page paginates and its older reviews could not be read, so the report flags Yelp as partial. The Google export covers the whole window, Apr 28 to Jul 27, 2026, and is described as complete for it.

**How the ratings are stated.** The headline gives a Google rating of 4.3 from 34 reviews, down from 4.6 in the prior 90 days. Yelp appears on its own line at 4.0 across 11 visible reviews. No blended figure is offered, and the report gives its reason: "These are separate populations and are not averaged together."